**What a lone catch-all loses on Claude API failures**

With one broad handler, a 400 that will never succeed looks the same as a 500 worth retrying. The Anthropic SDKs define a distinct class per HTTP status so code can tell them apart, and a catch-all discards that information. The remedy is a chain ordered most specific first, with the base class last. It separates non-retryable 4xx errors from retryable network, 500-and-above and 429 errors, though a spend-cap 429 cannot be fixed by retrying. Go and Rust do not follow this shape; the Python, TypeScript, Ruby, Java, C# and PHP SDKs do.